**`client.beta.messages.create` with Skills**

`client.beta.messages.create` is the Anthropic Python SDK method that sends a Skills request in the Claude Cookbook notebook "Claude Skills for financial applications" (October 15, 2025). Besides the model, token limit and user message, it carries the skill list in `container`, the code execution tool in `tools` and three beta identifiers in `betas`. `MODEL` is `claude-sonnet-5-5`.

```python
response = client.beta.messages.create(
    model=MODEL,
    max_tokens=4096,
    container={"skills": skills},
    tools=[{"type": "code_execution_20250825", "name": "code_execution"}],
    messages=[{"role": "user", "content": prompt}],
    betas=[
        "code-execution-2025-08-25",
        "files-api-2025-04-14",
        "skills-2025-10-02",
    ],
)
```